**I've recolored errors and success messages in my Claude Code theme, but I can't find the color for the auto mode indicator. Does it have its own token?**

The auto mode indicator is colored by `warning`, the same token that handles warnings and caution messages, so a change to `warning` affects all three. It is one of four status color tokens in a Claude Code custom theme. The others are `success` for success messages and passing checks, `error` for error messages and failures, and `merged` for the status of a merged pull request.

Set them under `overrides` in a theme file in `~/.claude/themes/`:

```json
{
  "base": "dark",
  "overrides": {
    "success": "#50fa7b",
    "error": "#ff5555",
    "warning": "#f1fa8c",
    "merged": "#bd93f9"
  }
}
```